**Q: Done experimenting with Claude Managed Agents in a Python notebook. What's the tidy way to shut down the session and the environment I created?**

Wait until the session is idle, then archive the session, followed by the environment. Both archive calls are in the Anthropic Python SDK's beta namespace and take `betas` with `managed-agents-2026-04-01`. Below, `session` and `env` are the objects returned by `client.beta.sessions.create` and `client.beta.environments.create`. The `wait_for_idle_status` function is a helper imported from the `utilities` module that the Claude Cookbook notebook uses, and it handles the waiting step:

```python
from utilities import wait_for_idle_status

BETAS = ["managed-agents-2026-04-01"]

wait_for_idle_status(client, session.id)
client.beta.sessions.archive(session.id, betas=BETAS)
client.beta.environments.archive(env.id, betas=BETAS)
print("archived")
```